Before writing any application code, a site reliability engineer named Bashir wants one terminal command that starts a Claude agent using his AWS credentials. He has collected fragments from chat messages and needs them assembled in one place.

The command calls Create Session, the beta Claude Managed Agents endpoint, on Claude Platform on AWS:

```bash
curl https://aws-external-anthropic.$AWS_REGION.api.aws/v1/sessions \
    -H 'Content-Type: application/json' \
    -H 'anthropic-version: 2026-10-21' \
    -H 'anthropic-beta: managed-agents-2026-04-01' \
    --aws-sigv4 "aws:amz:$AWS_REGION:aws-external-anthropic" \
    --user "$AWS_ACCESS_KEY_ID:$AWS_SECRET_ACCESS_KEY" \
    -H "x-amz-security-token: $AWS_SESSION_TOKEN" \
    -H "anthropic-workspace-id: $ANTHROPIC_AWS_WORKSPACE_ID" \
    -d '{
          "agent": "agent_011CZkYpogX7uDKUyvBTophP",
          "environment_id": "env_011CZkZ9X2dpNyB7HsEFoRfW",
          "initial_events": [
            {
              "content": [{"text": "Where is my order #1234?", "type": "text"}],
              "type": "user.message"
            }
          ],
          "title": "Order #1234 inquiry"
        }'
```

Bashir sets five variables: the region, access key ID, secret access key, session token and workspace ID. The `--aws-sigv4` and `--user` options sign the request with AWS SigV4, so no Anthropic API key appears. He replaces the agent and environment IDs with his own.